Turning speaker replies into a usable document starts with naming the fields that matter. A conference organizer could list name and company, session topic, preferred time, audiovisual (A/V) needs, travel arrangements, and bio and headshot status, then describe the deliverable, for instance a tracker with formulas and color-coded cells. Those two parts, what to extract and what to build, form the prompt to give Claude when the Gmail integration is turned on.